**Reading the full tree or clearing a drawing in a mod test**

Sometimes a Claude Code mod test needs everything that the mod's `ui.render` hook most recently drew and not only the first match that `find` gives. The handle from `$.ui.mount` provides that complete tree through `drawn()`. Once the test has finished with the drawing, for example before mounting the same pane for another app, it takes the drawing away with `unmount()`. The TypeScript below calls the handle `ui`.

```typescript
await ui.press({ key: 'tab-two' })
const afterPress = await ui.drawn()
await ui.unmount()
```